`datahub-mfe-configure-app` is a skill in the DataHub Skills plugin, listed in the Claude marketplace. It configures a DataHub instance to load and display a Micro Frontend (MFE) app. The listing gives cases for using it, among them a user who wants to register an MFE with DataHub, add an MFE to the nav sidebar, or set up MFE config for local development.